An instructor at a coding bootcamp is asked by a student why teams still need reviewers when automated style checkers already flag mistakes. Aravind Putrevu, Developer Relations Lead at CodeRabbit, answered that question in Anthropic's case study on his company, whose code review platform uses Claude. He named three troubles: "Teams struggled with manual review bottlenecks, inconsistent quality checks, and growing technical debt." He then gave existing tools their due and marked their limit: "While basic linting (automated checks for programming style and errors) and static analysis tools helped, they couldn't understand code context or provide nuanced feedback, unlike human reviewers." The instructor can pass on Putrevu's distinction. In his account, linters and static analysis were useful, but understanding context and giving nuanced feedback were things human reviewers did and those tools did not.